# Briefing: Packaging a Customized Plugin as a `.plugin` File

**Subject.** The cowork-plugin-customizer skill in Anthropic's knowledge-work-plugins repository customizes a plugin for an organization. Once all customizations are applied, it has Claude package the result as a `.plugin` file for the user.

**The command.** The package is a zip of the plugin directory. The `setup/` folder is excluded because it is no longer needed.

```bash
cd /path/to/plugin && zip -r /tmp/plugin-name.plugin . -x "setup/*" && cp /tmp/plugin-name.plugin /path/to/outputs/plugin-name.plugin
```

**Why the command has a copy step.** The archive is built in `/tmp/` and only afterwards copied to the outputs folder. The skill marks this order as important and says to follow it always: writing directly to the outputs folder may fail because of permissions and leave temporary files behind.

**The file name.** `plugin-name` in the command stands for the original plugin directory name. A plugin whose directory is `coder` is delivered as `coder.plugin`. The skill tells Claude not to rename the plugin or its files during customization; the work is limited to replacing placeholder values and updating content.

**What the user sees.** The file is presented with its `.plugin` extension so that the user can install it directly. According to the skill, presenting it this way shows a rich preview in which the user can look through the plugin files, and a button press accepts the customization.